A later setup run of a Claude Enterprise MCP tunnel can fail if the forward proxy intercepts TLS and the setup component's image lacks that proxy's CA certificate. Revoking the setup token doesn't remove this risk. For a running install, ask who created the install's CA. If the setup component did, choose the images for the forward proxy's CA by the "With a setup token" case, which always includes `tunnel-gateway`, even though the token has been revoked.